**Q: I've been splitting work between agents by what context each one needs. Does that same idea carry over to picking a coordination pattern?**

A: It does. Anthropic calls this approach context-centric decomposition: dividing work by what context each agent needs rather than by what type of work it does. Anthropic argued for it in an earlier post, and "Multi-agent coordination patterns" (April 10, 2026) says the principle also applies when choosing among its five patterns: generator-verifier, orchestrator-subagent, agent teams, message bus and shared state. The reason given is that the patterns differ in how they manage context boundaries and information flow.